An operator sometimes needs to redirect or halt a long agent run that is already in progress. With the anthropics/cwc-long-running-agents harness, redirecting means writing instructions into `STEER.md` at the project root, which the agent is shown a single time before the file is cleared, with no restart needed. Halting means placing an `AGENT_STOP` file at the project root, and all tool calls stay halted for as long as it exists. The hooks responsible are `hooks/steer.sh` for the first and `hooks/kill-switch.sh` for the second.